**Don't hard-code the list of reasons**

A developer on a property-management app stores the reason for each held or refused tool call in a strict enum column and throws an exception on anything unknown. She also prints the raw reason to tenants on the approval screen.

Both choices need changing. In Claude Managed Agents (beta), `ask` and `deny` judgements under the `auto` permission policy carry a `reason_code`, a string of at most 64 characters. The values come from an open registry. Today `ask` uses "indeterminate" and `deny` uses "high_risk" or "indeterminate", but clients must tolerate values outside that set. A plain text column sized for 64 characters and a default branch in her switch statement handle this.

On `ask` judgements the code is intended for client branching and audit rather than end-user display, so the approval screen should use her own wording instead.